Claude Managed Agents pairs a credential with an MCP server by comparing URLs. In the Sentry autofix quickstart, a credential URL that differs from the one in `agent.yaml` is one listed cause of `mcp_authentication_failed_error` on the first fix. Anyone changing the address must keep three places identical: the URL grepped for in `agents/setup.sh`, the field `mcp_servers[].url` in `agent.yaml`, and the value that `src/sentry-login.ts` imports from `src/fixer.ts`, which is named `SENTRY_MCP_URL`.